A spec, a savings figure or a superlative appears in campaign copy only if the operator provided it or the listing record from `get_listing` contains it; otherwise Claude is told to leave it out. Voice is handled by a single question: if tone matters and no brand voice has been saved, Claude asks one time and applies the reply afterwards. Both rules are written into the `marketing-campaigns` skill used by the merchant agent in Claude Commerce Agents.